**Q: Is it right that a Zoom App should have some fallback screen for when someone opens it in an ordinary browser?**

Yes, and the quick start in the Zoom plugin's zoom-apps-sdk skill does this. It wraps the Zoom Apps SDK `config()` call in try/catch, and on an error it logs `'Not running inside Zoom:'` and calls `showDemoMode()`. In the CDN example, `showDemoMode()` replaces the page with a "Preview Mode" heading and asks the visitor to open the app inside Zoom. That example runs `init()`, its function containing the `config()` call, on `DOMContentLoaded`. It also shows demo mode after 3 seconds if `sdk`, its variable for `window.zoomSdk`, is missing:

```javascript
document.addEventListener('DOMContentLoaded', () => {
  init();
  setTimeout(() => { if (!sdk) showDemoMode(); }, 3000);
});
```